Two remedies exist for thinking left in turns that an application puts back after the Claude API has summarized a conversation at a token trigger. The situation arises with compaction at a token threshold (beta) on models with preserved thinking, where that thinking does not carry over. The developer can remove it from the reinserted turns in code, or leave the removal to the API by setting `prefix_mismatch_behavior: "drop_block"`.